`limits.max_active_sessions` belongs to the `memory` store, and `scheduler.max_concurrent_turns` belongs to the `postgres` store, on a self-hosted Claude Managed Agents server. The former (`CMA_LIMITS__MAX_ACTIVE_SESSIONS`) is the most sessions that run a turn at once. Its default is `64`, and `0` removes the limit. The latter (`CMA_SCHEDULER__MAX_CONCURRENT_TURNS`) is the most turns that one server runs at once, with a default of `128` and a minimum of `1`. Each applies only with its own `store.backend` value.